The Zoom Users API, as counted in the Users API reference of the partner-built Zoom plugin in Anthropic's knowledge-work-plugins repository, has 71 endpoint operations. An operation is one HTTP method on one path, and the 71 operations are spread over 41 path templates. They are grouped under 4 tags: Contact Groups has 8 operations, Divisions has 7, Groups has 21 and Users has 35.